**How to build an ingress/egress graph with the claude-tag-oncall charts reference**

An ingress/egress graph shows what flows in and out at a boundary. The claude-tag-oncall plugin defines it in `references/charts.md` for traffic, bandwidth, saturation or cost questions, and names four example boundaries: a region pair, a cluster edge, a load balancer and a third-party API. These are the steps that Claude is asked to follow.

1. **Get the data from the responder's own tools.** The spec fixes only the picture and supplies no queries. Examples of where the numbers come from are the cloud provider's quota and flow metrics, the proxy's byte counters and the balancer's logs.
2. **Draw in and out together.** Both directions share one panel and one unit, bytes/s or requests/s, so that any asymmetry is visible. Several boundaries mean several panels, one for each.
3. **Break the change down by source→destination pair.** Use stacked areas over the window, or ranked bars for the spike window. Sort so that the pair carrying the change leads.
4. **Rank by growth.** Compare each pair with a pre-spike baseline and order the pairs by how much they grew. Ranking by absolute size is ruled out, since the biggest steady flow would then always come first and say nothing.
5. **Mark the spike window and the limit.** Where a quota or capacity limit exists, draw it as a labelled line. The stated reason is that headroom is usually the question being asked.